Placement validation for mid-conversation system messages in the Claude Messages API checks both neighbors of a `role: "system"` entry that carries content (`text`, `tool_addition`, or `tool_removal` blocks). The turn before it has to be a `user` turn, or an `assistant` turn whose ending is a server tool result. After it comes either an `assistant` turn or the end of `messages`. Both conditions must hold, and every other arrangement is answered with a 400 error. The rule applies on the models that support these messages, Claude Opus 5.6 among them.